**Q: I'm new to administering Claude Tag. Can I reach it from the Anthropic TypeScript SDK, including its Slack settings and usage numbers?**

Yes, if your organization is a Claude Enterprise organization. Version 1.3.0 of the Anthropic TypeScript SDK, released on 2026-10-23, added Claude Tag endpoints for Claude Enterprise organizations.

Version 1.8.0 (2026-11-10) extended that support in two ways. It added `reply_mode` to the Claude Tag Slack channel settings, and it added Claude Tag metrics to two analytics reports: the summaries report and the users report. Use 1.8.0 or later if you need `reply_mode` or those metrics.